Claude's extended thinking is typically used for solving mathematical problems, debugging code, and analyzing philosophical concepts. Two example prompts are "optimize this algorithm for better performance" and "analyze the bioethics of organ donation from multiple perspectives." Each is a complex reasoning task that doesn't require recent info from the web, and extended thinking lets Claude explore multiple angles before it concludes.